A research coordinator at a university lab has two questions on the same morning. The lab director wants an overview of the invitations to the lab's Anthropic organization, and a graduate student has sent the ID of one invitation and asked her to look it up.

Anthropic's beta organization API answers these with two separate read operations among its Invites endpoints:

```
GET /v1/organizations/invites
GET /v1/organizations/invites/{invite_id}
```

The first is List Invites, which lists the organization's invites and suits the director's request. The second is Get Invite, which retrieves one invite by its ID, so the coordinator puts the student's ID in place of `{invite_id}`. Both use the `GET` method. The path tells them apart: without an ID it lists the invites, and with an ID it retrieves a single one.